**Q: Seeing `request_too_large` from Claude's web search on a five-word query. Isn't that the long-query error?**

The long-query error is `query_too_long`. `request_too_large` means that the whole search request is too big, typically because of a long domain filter list, so inspect your `allowed_domains` or `blocked_domains` entries first. The web search tool on the Claude API has six `error_code` values:

| Code | Meaning |
|---|---|
| `request_too_large` | Search request too large |
| `query_too_long` | Query exceeds the maximum length |
| `invalid_tool_input` | Invalid search query parameter |
| `max_uses_exceeded` | Maximum web search uses exceeded |
| `too_many_requests` | Rate limit exceeded |
| `unavailable` | Internal error |

These codes appear in a `web_search_tool_result_error` object inside an HTTP 200 response.